**Our team normally keeps Cloud Run's IAM check on for every service. Why can't I do that with Claude apps gateway, and what authenticates users if I don't?**

Cloud Run's invoker IAM check has to let unauthenticated requests through for Claude apps gateway, because the gateway's clients don't send a GCP token. The gateway handles identity itself by running its own OpenID Connect (OIDC) sign-in.

Authentication therefore happens after a request reaches the container: the gateway's OIDC sign-in authenticates it there, and `allowed_email_domains` in the `oidc` block of `gateway.yaml` controls which email domains may sign in. Keep Cloud Run's `--ingress` setting in place too, so that the service stays limited to your corporate network.